Which models are named on every platform that spells out its support for Enterprise Frontier Safeguards (EFS) for a company's customers? The Claude API, Amazon Bedrock (bedrock-runtime) and the two Claude Models on Google Cloud offerings, Anthropic managed and Google managed, all give explicit lists, in beta on the Messages API. Claude Platform on AWS is the exception, since its entry reads "All models". Comparing the explicit lists leaves three names in common: Claude Fable 5, Claude Fable 5.1 and Claude Fable 5.2.